# Comparing identifiers under `sources.reply_mode` in `anthropic_beta_claude_tag_slack_workspace`

The `anthropic_beta_claude_tag_slack_workspace` resource of the Anthropic Terraform provider (public beta) stands for a Slack workspace that an organization has connected. Beneath `sources.reply_mode` it exposes five String identifiers, all read-only, in two styles.

| Path below `sources.reply_mode` | What it identifies | Starts with |
|---|---|---|
| `slack_channel.slack_channel_id` | The channel | `slch_` |
| `slack_parent_channel.slack_channel_id` | The parent channel | `slch_` |
| `slack_workspace.slack_workspace_id` | The workspace | `slws_` |
| `slack_grid_channel.slack.channel_id` | The channel, by Slack's identifier | `C` or `G` |
| `slack_grid_channel.slack.workspace_id` | The workspace the channel is in, by Slack's identifier | `T` |

The first three rows share a pattern. Each identifier sits directly inside its nested schema and carries a lowercase prefix: `slch_` for a channel or a parent channel, and `slws_` for a workspace.

The last two rows sit one level deeper, inside the read-only `slack` attribute of `slack_grid_channel`. That attribute holds Slack's own identifiers for the channel under another workspace. A `channel_id` looks like `C0456EFGH`, and a `workspace_id` looks like `T0123ABCD`. These two names also lack the `slack_` prefix found on `slack_channel_id` and `slack_workspace_id`.

An identifier also appears when the resource is imported. Import is supported through the `terraform import` command, and the provider's example writes the identifier as the placeholder `'<id>'` after the resource address:

```shell
terraform import anthropic_beta_claude_tag_slack_workspace.example_beta_claude_tag_slack_workspace '<id>'
```